# Design note: a scheduled CSV export of Claude API costs

**Goal.** Give the finance team a file of Claude API spending that opens in external analysis tools. The job is a Python script that reads the `cost_report` endpoint of the Usage & Cost Admin API and follows the Claude Cookbook's `export_costs_to_csv` example.

**Why a batch job.** The Usage & Cost Admin API is built for historical analysis and is not meant for real-time monitoring. A periodic export of past days matches that purpose, while a live spending ticker does not.

**Time window.** The range closes at midnight UTC of the current day and opens `days_back` days earlier. The default for `days_back` is 30.

```python
end_time = datetime.combine(datetime.utcnow(), time.min)
start_time = end_time - timedelta(days=days_back)
```

**Columns.** The file has five: `date`, `workspace_id`, `description`, `currency` and `amount_usd`. When a result has no currency, the column falls back to `"USD"`.

**Flattening.** Responses nest results inside time buckets, and buckets are spread across pages. The job turns each result of each bucket on all pages into one row dict, appends it to `rows`, and writes once at the end:

```python
if rows:
    with open(output_file, "w", newline="") as csvfile:
        writer = csv.DictWriter(csvfile, fieldnames=rows[0].keys())
        writer.writeheader()
        writer.writerows(rows)
```

**Empty periods.** With no rows, no file is written. The job instead prints a suggestion to lengthen the date range or to check for recent API usage.

**Rollout.** The first runs use a small range, such as `days_back=2`, and move to the full 30 days after the output is checked. Before launch, the team should also decide what data retention its use case requires.